`/pattern-audit` is a custom skill that a user creates by asking Claude to save a pattern consistency audit done in Claude Cowork. Given a pattern name, it looks for existing instances and writes a comparison with a reuse recommendation. The audit should run before any new pattern enters review. This prompt creates the skill:

```
Save this as /pattern-audit. It should take a pattern name, search Figma, the codebase, and Amplitude for existing instances, and write the side-by-side with a reuse recommendation to Design-system/Audits/<pattern>.md.
```